**Troubleshooting: surprises after linking a cloud account**

These entries cover cloud accounts linked to an Anthropic organization through Anthropic's Verification Portal. Verification access means the permissions that your cloud admin granted Anthropic during the linking setup.

**I can't find my Google Cloud project ID among the linked accounts.**
The project ID is what you enter when linking, but the portal identifies the linked project by project number. Search the list for the number instead.

**I removed Anthropic's access, and the account still shows up as linked.**
This is expected. Taking away verification access leaves the link in place. If you meant to unlink the account, contact your Anthropic account team or Anthropic support, because you can't unlink it yourself.

**I can't refresh my linked AWS account or Google Cloud project.**
Check whether someone removed the verification access. On these two clouds, a refresh stays unavailable while the access is missing. Grant the access again first.

**The account is linked to the wrong organization.**
Moving it isn't self-service. Your account team or Anthropic support handles a move to another organization.

**I gave the wrong answer about what the account is used for.**
For AWS accounts and Google Cloud projects, the portal can ask you to choose **Internal use** or **Customer use**. Once you have answered, you need Anthropic support to correct the choice.